**Q: tmux copy mode shows only one screen of my attached session, and my `tui` setting seems ignored. Bug?**

That's expected. Claude Code always draws an attached background session in fullscreen mode, whatever `tui` is set to. A background session has no terminal scrollback that output could be appended to, so there's nothing for your terminal's native scrolling or tmux copy mode to reach beyond the current viewport. Any fullscreen terminal application behaves the same way.

To move through the history, use `PgUp`, `PgDn` or the mouse wheel, or press `Ctrl+O` for transcript mode. Background sessions are managed from agent view (`claude agents`), which is a research preview whose shortcuts may change.